**Q: I only want to ship one slash command for Claude Code. Am I right that two files are enough, a manifest and the command?**

Yes. The plugin-structure skill in Anthropic's plugin-dev plugin calls this the minimal plugin pattern: a single command with no dependencies. You need two files:

- `.claude-plugin/plugin.json`, the manifest, holding just the `name` field
- one Markdown command file in `commands/`, which in the skill's example is `commands/hello.md`

The manifest can be this short:

```json
{
  "name": "plugin-name"
}
```

In the skill's example, both folders sit inside a plugin directory called `my-plugin/`. The `commands/` folder belongs at the plugin root, next to `.claude-plugin/` and not inside it.